A gardening-advice app is trying out a beta feature of the Claude API through `$client->beta->messages`. The developer also wants to log a rate-limit header from those calls, and wonders whether beta calls expose the HTTP response.

They do. In the Claude API PHP SDK, `$client->beta->messages->raw` behaves like `$client->messages->raw`: it returns the HTTP response, takes one array of camelCase keys in place of named arguments, and offers `parse()` for the normal result. The betas go in that same array under the `'betas'` key. Below, `$betas` stands for the app's value for that key.

```php
$response = $client->beta->messages->raw->create([
    'model' => 'claude-opus-5-6',
    'maxTokens' => 1024,
    'messages' => [['role' => 'user', 'content' => 'When should I prune roses?']],
    'betas' => $betas,
]);

echo $response->getHeaderLine('anthropic-ratelimit-requests-remaining'), "\n";
$message = $response->parse();
```